A first-year analyst is building a market overview slide that lists what the bank counts as part of the market, what it leaves out, some commentary and a ranking of players. He is unsure which marker belongs in front of each kind of line.

The pitch-deck skill, part of the Pitch Agent plugin in Anthropic's financial-services repository on GitHub, picks the bullet symbol by context. A ✓ marks included or positive items, such as things within scope or features present. An × marks excluded or negative items, such as things outside scope or features absent. A • serves neutral lists, general enumeration and commentary. Numbers (1. 2. 3.) are for process steps and rankings, and – marks secondary points under a main bullet. On his slide, in-scope segments take ✓, out-of-scope segments take ×, commentary takes • and the ranking is numbered.